A conversation that uses Agent Skills on the Messages API has two container needs: loading the skills at the start, and returning to the same container afterward. The Anthropic Go SDK meets both with one non-beta structure. The opening request supplies only the skills list; a follow-up supplies that identical list plus the container's `ID`. The structure is `&anthropic.ContainerParams{Skills: skills}`, placed in the `OfContainers` variant of `Container`.

```go
container := anthropic.MessageCreateParamsContainerUnion{
    OfContainers: &anthropic.ContainerParams{Skills: skills},
}

// After the first response, for the next request:
if response.Container.ID != "" {
    container.OfContainers.ID = anthropic.String(response.Container.ID)
}
```